Kwame's export of the connectors that staff can't ask for in claude.ai always stops at exactly 20 rows, though his Claude Enterprise organization has barred far more. He is seeing the default page size of the List Connector Request Blocks endpoint, part of the Claude API's beta Connectors API. The `limit` query parameter defaults to 20 and accepts values from 1 to 1000.

```bash
curl "https://api.anthropic.com/v1/organizations/connector_request_blocks?limit=1000" \
    -H 'anthropic-version: 2026-10-21' \
    -H 'anthropic-beta: ce-connectors-2026-09-16' \
    -H "Authorization: Bearer $ANTHROPIC_API_KEY"
```

Each response also has `next_page`, a string or null. When it holds a string, Kwame passes that value as the `page` query parameter of the following request. The cursor is opaque, so he sends it back unchanged. The API is limited to Claude Enterprise organizations without HIPAA readiness enabled.